**How teammates find work and check its status**

Several Claude Code instances working in parallel need a common view of where each task stands and what is still open. In an agent team, the experimental feature where a lead session coordinates teammates, an agent can look up task status and claim work that is available. That ability has a condition: the agent must have the Task tools. The place where this status and open work are tracked is the team's shared task list.